After a merger, a hospital network's collaboration manager inherits several Slack workspaces that belong to the organization through a larger company-wide Slack arrangement. When she asks for the channels Claude is set up in for one of them, she gets a not-found error instead of an empty list.

This is expected behavior of the Claude Tag List Slack Channels endpoint, a beta endpoint in the Claude API:

```
GET /v1/organizations/claude_tag/slack_channels
```

The endpoint lists the set-up channels of a single Slack workspace. When the organization owns that workspace only through a Slack Enterprise Grid, the request returns 404 until the workspace is set up. Her 404 may therefore not mean she mistyped anything. If the workspace in her request is one that the network owns solely through the Enterprise Grid and it has not yet been set up, a 404 is the documented response for now.